Tomás keeps his test prompts for a spreadsheet analysis skill in a notes app, marking some with a tick and some with a cross. He wants them in a form that a script can read.

For Agent Skills, these labeled prompts are called trigger eval queries, and they can be saved as a JSON array of objects. Each object carries a `query` string holding the realistic user prompt and a `should_trigger` boolean recording whether the skill ought to load for it. Tomás's ticks become `true` and his crosses become `false`:

```json
[
  { "query": "I've got a spreadsheet in ~/data/q4_results.xlsx with revenue in col C and expenses in col D — can you add a profit margin column and highlight anything under 10%?", "should_trigger": true },
  { "query": "whats the quickest way to convert this json file to yaml", "should_trigger": false }
]
```

He should aim for about 20 entries.